**I figured tool definitions and the system prompt were setup and didn't eat into Claude's context. Right?**

No, both of them count. On the Claude API, the context window, which is the text the model can reference when it responds, is filled by every part of the request. That covers the system prompt, your tool definitions, and each message in `messages`. Whatever those messages carry counts as well, including tool results, images, and documents. The output side shares the same space: what Claude generates for the turn counts, and so does its extended thinking. An agent with a long system prompt and many tools has therefore used part of the window before the user's message is even added.